The plan at a bookkeeping startup looks tidy: bring the expense-categorizing agent back and make the first message "Do not change any ledger entries." One session, however, ended on a model call that failed.

That instruction may be read too late. On a self-hosted Claude Managed Agents server, when a session's last model call failed or came back empty, the next message can make the server repeat the call. The agent can then call tools before it reads the new message. A tool result that arrives late or arrives twice can restart a failed model call as well.

There are two ways out. Archiving the session prevents both cases, but it's permanent and can lose `/workspace`, so the files are copied first. Otherwise the team holds back its applications and its own workers, ends the unfinished turns with `user.interrupt` events, and restarts everything after the last session.